When an MCP server reaches Claude Code through a plugin, a permission rule for it has to include the plugin's name along with the server's. Take a plugin called `my-plugin` that supplies a server called `database-tools`. Writing a rule for all of its tools means using `mcp__plugin_my-plugin_database-tools__*`, in which the middle portion, `plugin_my-plugin_database-tools`, is what Claude Code calls the plugin-scoped form.